**Claude Opus 5 and Opus 4.7 show identical numbers, so they must draw on one "older Opus" bucket, right?**

They don't. Claude Opus 5 has its own Claude API rate limits, while Opus 4.7 belongs to the Claude Opus 4.x group, shared with Opus 4.8, Opus 4.6 and Opus 4.5 (Opus 4.5 is deprecated on the Claude API). Claude Sonnet 5, Claude Sonnet 4.6 and Claude Haiku 4.5 each have a separate set as well. All five sets carry these per-minute limits on requests (RPM), input tokens (ITPM) and output tokens (OTPM):

- Start: 1,000 RPM, 2,000,000 ITPM, 400,000 OTPM
- Build: 5,000 RPM, 5,000,000 ITPM, 1,000,000 OTPM
- Scale: 10,000 RPM, 10,000,000 ITPM, 2,000,000 OTPM